`tags.claude_apps`, which reports chat and session tags in the Usage and Cost Analytics API on Claude Platform (beta, header `analytics-usage-cost-2026-08-24`), is `null` in two cases that involve projects. The first is usage in a project that had no value for the tag. This holds even when the chat or session had a value before it moved into that project. The second is usage that occurred in a project but has no project recorded. Rows of both kinds are expected.